**The `not_available` installation setting as an alternative to deletion**

`not_available` is a value of a Plugin's organization-wide installation setting in a Claude Enterprise organization. Applied to an organization-owned Plugin, it takes the Plugin out of use reversibly. It is the alternative to the Plugins API's Delete Plugin endpoint (`DELETE /v1/organizations/plugins/{plugin_id}`), which is permanent. One more step is needed when group settings exist: remove or change them, because a group setting overrides the organization-wide setting for the members of that group.